**Q: Syntax for the chronology command in litigation-legal? And can it do a timeline for one witness?**

It can. In Anthropic's claude-for-legal repository, the litigation-legal plugin's chronology skill is invoked as `/chronology`, and its argument hint reads:

```
[slug] [--format=working|sof|witness-[name]]
```

The slug identifies the matter. The `--format` flag chooses among three kinds of output: `working` gives a working timeline, `sof` gives the statement-of-facts (SoF) variant, and `witness-[name]` gives a timeline specific to one witness, with that person's name in place of `[name]`. Use the last form for your single-witness timeline.